**Reviewing a PR that adapts a Claude API cURL example for Claude Models on Google Cloud (Anthropic managed). What's my checklist?**

Check three things.

1. **The URL.** `https://api.anthropic.com` should be gone, replaced by the project-scoped base URL on `claude.googleapis.com`, with the original API path appended.
2. **The credential.** The `x-api-key` header must be removed. An `Authorization: Bearer` header carrying a Google access token takes over its job.
3. **The workspace.** Any `anthropic-workspace-id` header must be removed too, because the workspace ID now lives in the URL.

For a Messages call, the target should have this shape:

```text
https://claude.googleapis.com/v1/projects/{project}/locations/global/workspaces/{workspace}/invoke/v1/messages
```

The request body and the `anthropic-version` and `anthropic-beta` headers carry over unchanged. Very large payloads deserve a second look, since Messages and Token Counting requests have a lower size limit on this offering.